What happens if a bug spawns a flood of sessions overnight? A developer at a warehouse-robotics vendor raises the worry in a design review. The company's agents run on self-hosted Claude Managed Agents, a model reviews their sessions each day, and he is considering a home-made kill switch for runaway review costs.

Risk detection, the feature performing those reviews, has a ceiling of its own. Its checks stop at a daily spend limit of $2,000 USD. That amount is measured at list prices, so list prices are the basis to use when estimating how close a busy day might come. The spend itself consists of calls to Claude Haiku 5.5, which the server's inference provider bills. If the vendor wants to hold costs down further, an administrator can select fewer agents to review.